Kofi hears from a teammate that a bug in their Claude Code formatting plugin was fixed yesterday. His habit is to remove the plugin and install it again to pick up new releases, and he has a Claude Code session open that he would rather not close.

The shell command `claude plugin update <plugin> [options]` does the job in one step, bringing a plugin to the latest version its marketplace offers. A marketplace is the catalog the plugin comes from, written after the `@`:

```bash
claude plugin update formatter@my-marketplace
```

Claude Code prints `Checking for updates for plugin "formatter@my-marketplace"…` and then the result. The new version loads in the next session. To use it in the session already running, Kofi types `/reload-plugins` there. A bare name such as `formatter` also works, unless installed plugins from different marketplaces share that name.